**Invariants I10 and I11 in validate-plugins**

I10 and I11 are text rules among the invariants that the `validate-plugins` action in anthropics/claude-plugins-community applies to Claude plugin marketplace entries. I10 forbids hidden Unicode in `name` and `description`, covering zero-width characters, the BOM and bidi controls. I11 requires `name` to match this regular expression:

```
^[a-z0-9][a-z0-9-]{1,63}$
```